**Creating a custom role and attaching it to a group: one place or two?**

*Sorry if this is obvious, it's my first week managing a claude.ai organization. Once I build a custom role for Security posture access, do I go somewhere else to hand it out?*

Both jobs happen on one page: Roles settings (https://claude.ai/admin-settings/roles), under **Organization settings** in claude.ai. You set up custom roles there and assign them to groups there.

Inside a role, open the **Admin permissions** tab. Two rows matter for the Security posture page. **Owner access** is a row of its own. **Security posture**, where present, is the row that offers the settings **Can view** and **Can manage**. Keep in mind that a custom role opens the page only for members whose role type on the Members page is **Custom**.